`displayName` appears on two objects in the vault API of Claude Managed Agents (beta): the vault, which stores MCP (Model Context Protocol) server credentials, and each credential inside it. In the Anthropic PHP SDK it is a named argument that holds a human-readable label. Here the vault is labeled `'Alice'` and its Slack credential `"Alice's Slack"`, with `$auth` standing for the credential's `auth` array.

```php
$vault = $client->beta->vaults->create(
    displayName: 'Alice',
    metadata: ['external_user_id' => 'usr_abc123'],
);

$credential = $client->beta->vaults->credentials->create(
    vaultID: $vault->id,
    displayName: "Alice's Slack",
    auth: $auth,
);
```